**Inspecting a Plugin's version history in the Claude API**

To see which versions a Plugin holds, starting from the newest, a Claude API caller sends this request, known as List Plugin Versions:

```
GET /v1/organizations/plugins/{plugin_id}/versions
```

Fetching just one version takes a longer path that ends in `{version}`. It returns either the version with a given ID or the newest version that the Plugin has, and the operation is called Get Plugin Version:

```
GET /v1/organizations/plugins/{plugin_id}/versions/{version}
```